**Data Sources and Data Problems in a Claude-Generated Sales Briefing**

A personalized briefing depends on joining marketing data to account data, and both can be incomplete or unstable. The weekly sales digest that Adam Ward, a field marketer at Anthropic, built with Claude Code shows how one team handled this, according to his article of August 24, 2026.

The foundation is BigQuery, the marketing team's source of truth, which covers data from HubSpot, Clay, and Salesforce. Ward gave Claude access to it through MCP and, wanting a simple start, first used only the single source of truth for events and webinars. Personalization came from two further inputs: each rep's territory in the CRM and relevant account updates in Slack. Over time he worked with other marketing teams to enrich the data, and the briefing came to include blog articles, ebooks, customer stories, webinars, and events from Anthropic's partner ecosystem.

One early problem was a missing value. An event lacked a URL in its source sheet, and Claude composed an address that looked plausible but went nowhere. The team immediately wrote a hard rule into the prompt: never invent a URL. Links thereafter appeared only when copied character for character from the sheet. A subsequent version left out linkless events altogether, on the reasoning that an event sellers cannot register anyone for is just noise.

A different problem was shifting structure. The columns of the field events sheet were rearranged three times in six weeks. The prompt was therefore revised so that each run begins by reading the header row and verifying the column map before anything is composed. A hard-coded "look at Column C" gave way to wording along the lines of "Look at the column with the event URL."